**Q: Our meeting records go stale whenever Zoom's webhook events show up late or never arrive. What does the Zoom plugin suggest?**

Go back to the Zoom REST API. The High-Volume Meeting Platform use case in the Zoom plugin, a partner-built Claude plugin in Anthropic's knowledge-work-plugins repository, makes it a core rule to reconcile state from REST when event delivery is delayed or incomplete. For missing lifecycle events in particular, the fallback is a scheduled reconciliation poller that repairs the projection, the view of meeting state built from incoming events. That Reconciliation Poller belongs to the recovery part of the architecture, next to Retry Workers and dead-letter queue (DLQ) Replay.